# Design review: a browser tied to the MCP session

A team submitted this plan for a Playwright-style Model Context Protocol (MCP) server built on the reference MCP TypeScript SDK:

> One browser instance per MCP session. The server runs on several nodes with `StreamableHTTPServerTransport`. After a disconnect, the client resumes its session and finds its browser. The stdio prototype kept state without trouble.

The reviewer's comments draw on SEP-2567 (created 2026-03-11, status Final), the proposal that removes protocol-level sessions.

**On "one browser per session".** The plan needs to know what a session corresponds to. It could be one user turn, one agent process, or one long-lived chat, and hosts gave different answers. SEP-2567 argues that a server author in this position designs against an abstraction whose semantics the server does not control. Subagents add more uncertainty, since no convention said whether a subagent shares its parent's session or gets its own.

**On "the client resumes".** According to SEP-2567, almost no clients resumed a prior session after a disconnect or restart.

**On "several nodes".** Even a client that attempted resumption could not be honored by a multi-node deployment, because the reference TypeScript SDK had no public API for reconstructing a session on a different node. A March 2026 issue (modelcontextprotocol/typescript-sdk#1658) reported that `StreamableHTTPServerTransport` kept session state in private instance fields, with no API to rehydrate it from external storage.

**On "the stdio prototype worked".** SEP-2567 observes that apparent successes with session state are usually stdio servers depending on how long their process lives. That is a transport property, so the prototype does not show that the protocol's session preserved anything.

**Requested change.** Expose a `create_browser()` tool that returns a server-minted `browser_id`, and have the model pass that ID into later calls. Check the current MCP specification for authoritative requirements.